The allowlist limits in the Claude Admin API's IP allowlist endpoints (beta) set three bounds on size. The list holds up to 1,000 ranges. One request can add and remove at most 450 ranges, with additions and removals counted together. A range that you add can be no broader than `/8` for IPv4 or `/32` for IPv6. A range or a list that already exceeds these bounds is allowed to stay, but a removed range that is over the limits can't be added back.